**Q: Claude Code with an API key. I want a long prompt cache on my main conversation but not on subagents. Possible?**

Yes, with two separate settings. Claude Code 2.1.243 (August 25, 2026) added `promptCacheTtl` and `subagentPromptCacheTtl`. TTL stands for time to live, which is how long cached prompt content is kept. The pair was added so that API-key users and cloud-provider users can keep a 1-hour prompt cache on the main conversation while subagents stay at 5 minutes. Your API-key setup is one of the two cases that the release named. `subagentPromptCacheTtl` is the setting for subagents, and `promptCacheTtl` is the one for keeping the 1-hour cache on your main conversation.